An e-commerce team wants agents that run scripts against product catalogs on Amazon EKS, on nodes set aside for agent code. They need to know how to prepare those nodes.

For self-hosted Claude Managed Agents on Amazon EKS, the sandbox pods need a node group where gVisor, a sandboxed runtime, is available. Its `runsc` must be registered as a containerd handler named `runsc`. The nodes carry the label `cma.anthropic.com/sandbox-node=true` and the taint `cma.anthropic.com/sandbox-node=true:NoSchedule`.

The Helm chart registers the `gvisor` RuntimeClass against that handler, so the team supplies the handler on the nodes and the chart supplies the RuntimeClass. They also set `platform` to `eks` in `cma-values.yaml`, and the cluster needs the upstream Agent Sandbox controller with its extensions and a network plugin that enforces NetworkPolicy.